**Markers that land in the wrong place on large scans**

On an archive's digitizing tool, highlights meant for handwritten signatures now sit off to one side, and token use per page has jumped. The tool converts the positions that Claude reports back to the original scan, using a hard-coded 1,568. It recently moved from Claude Sonnet 4.5 to Claude Sonnet 5.6, and no request fails.

The per-image limits changed:

| Limit | Claude Sonnet 4.6, Sonnet 4.5, Sonnet 4, Haiku 4.5 | Claude Sonnet 5.6 |
| --- | --- | --- |
| Long edge | 1,568 pixels | 2,576 pixels |
| Visual tokens | 1,568 | 4,784 |

Code that rescales point or bounding-box coordinates has to use the higher limits with Claude Sonnet 5.6. The lower ones can produce wrong coordinates without any error. The larger limits also account for the token jump: a 2,000×1,500 image uses about 2.5 times as many tokens.